**We post the same artwork in several places and each one wants a different shape. Can Adobe's Claude plugin help with that, and how do I get the results out?**

It can. Adobe for Claude, listed in the Claude marketplace, includes a capability for adapting assets to different channels. The plugin resizes and crops images for social platforms and for other formats, so the feature is not limited to social media. After the resizing and cropping, you can download the finished assets and share them. You start by describing the change you want in your Claude conversation.